The confirmation dialog for enabling Smart Summary (AI-generated meeting summaries) is displayed by the app itself in the Zoom plugin's example for the Zoom Meeting SDK for Windows, found in Anthropic's knowledge-work-plugins repository. Its title comes from `GetTipTitle()` and its text from `GetTipString()`, each returned as a `const zchar_t*`. Once the tip has been shown, the app finishes with `Confirm()` or `Cancel()`.

```cpp
const zchar_t* title = handler->GetTipTitle();
const zchar_t* tip = handler->GetTipString();
handler->Confirm();  // or handler->Cancel();
```

The `handler` is an `IMeetingEnableSmartSummaryActionHandler*`, supplied by `onSmartSummaryEnableActionCallback`.